Mailchimp covers email as a channel in the growth-pulse skill of Anthropic's Small Business plugin, and it feeds three views. Campaign return comes from campaign analytics with revenue attribution: opens, clicks and attributed revenue per campaign. Channel trend comes from e-commerce analytics, which give the email-attributed slice of revenue. Lead volume comes from audience-growth analytics, meaning subscribers added and lost in the period.